# Code review: prompt methods in a Python MCP client

**Goal of the change:** let a Model Context Protocol (MCP) client list all prompts that the server offers and fetch a particular one with its variables filled in. A prompt is a message template defined on the server, and `self.session()` gives the client's session with that server.

**Submitted code**

```python
async def list_prompts(self) -> list[types.Prompt]:
    result = await self.session().list_prompts()
    return result

async def get_prompt(self, prompt_name, args: dict[str, str]):
    result = await self.session().get_prompt(prompt_name, {})
    return result
```

**Comment 1, on `list_prompts`.** The session call is right, but the annotation promises a list of `types.Prompt`. That list is held in the result's `prompts` attribute, so please return `result.prompts`.

**Comment 2, on the empty dictionary.** The method accepts `args` and then discards it. The arguments that a client sends reach the server's prompt function as keyword arguments, and that hand-off is how variables are interpolated into the prompt. With `{}` in that position, the caller's values never reach the server. Pass `args` along with `prompt_name`.

**Comment 3, on what `get_prompt` returns.** Callers want the prompt's messages, which are in the result's `messages` attribute.

**Revised code**

```python
async def list_prompts(self) -> list[types.Prompt]:
    result = await self.session().list_prompts()
    return result.prompts

async def get_prompt(self, prompt_name, args: dict[str, str]):
    result = await self.session().get_prompt(prompt_name, args)
    return result.messages
```

Approved after revision. Each method now awaits the session function of the same name and returns the attribute that holds the data.